**Troubleshooting: an MCP SDK will not accept a number as a tool's `outputSchema`**

**Symptom.** A Model Context Protocol (MCP) tool returns a plain count. Its author declares a numeric `outputSchema`, the schema that describes a tool's result, and the SDK's types allow only an object schema.

**Likely cause.** The SDK still follows the rules from before SEP-2106 (created 2026-01-06, status Final), under which `outputSchema` was restricted to `type: "object"`. The proposal's implementation guidance tells SDKs to remove that constraint from their `outputSchema` types and allow any valid JSON Schema.

**Expected behavior.** In the proposal's TypeScript SDK reference implementation, any valid JSON Schema object is accepted as `outputSchema`, whether it describes primitives, arrays, objects or compositions. The update reached the high-level `McpServer` API too, which supports array and primitive `outputSchema` there.

**A known working case.** The `get-count` demo tool on the `everything` server returns a raw number:

- `outputSchema` is `z.number()`, which puts a primitive type at the root.
- `structuredContent`, the field holding the structured result, is the direct primitive `42`, not an object around it.

**A similar refusal that is correct.** An SDK that insists on `type: "object"` for `inputSchema`, the schema for a tool's arguments, is following the guidance. SDKs retain that requirement and open `inputSchema` only to additional JSON Schema properties.

**If the failure is on the client.** A client written before SEP-2106 may reject non-object `structuredContent`. The server must also send the serialized JSON in a `TextContent` block whenever it returns a primitive or an array.

The finalized proposal does not track later protocol changes, which appear in the current MCP specification and its changelog.